**Claude Code: `--continue` and `--resume` in non-interactive mode**

`--continue` and `--resume` are the two flags that carry a conversation forward when Claude Code runs non-interactively, meaning with `claude -p` (also spelled `--print`). The `--continue` flag picks up the most recent conversation. The `--resume` flag, given a session ID, picks up the one specific conversation that the ID names.

```bash
claude -p "Now focus on the database queries" --continue
claude -p "Continue that review" --resume "$session_id"
```

In the second line, `$session_id` is a shell variable holding the ID of an earlier session.